**Cataloging shared workspaces without asking every team**

Each product line at a toy maker keeps a shared space in claude.ai with its own instructions, reference notes, and files. A developer maintains a directory of these spaces by emailing team leads a form, and it is always out of date.

These spaces are projects, which bundle related chats with custom instructions, knowledge base content, and attached files or text documents. For Claude Enterprise organizations, the Compliance API exposes them through four endpoints:

- List projects
- Get project details
- List project attachments
- Get project document content

Authenticate with a Compliance Access Key that has the `read:compliance_user_data` scope, because an Admin API key gets 403 Forbidden. List the projects, fetch each one's details and attachments, then read text documents by ID. The same endpoints also return projects in the new projects experience, in which Claude runs the work in remote sessions.